**Download Eligibility List with curl on the Claude API**

Download Eligibility List, a beta endpoint for platforms that Anthropic has approved, fetches one eligibility list version's file. On the Claude API the request goes to `api.anthropic.com`, with the version's `elst_...` ID in `$ELIGIBILITY_LIST_ID` and the API key sent as a bearer token. The `anthropic-beta` header carries the required beta value.

```bash
curl https://api.anthropic.com/v1/user_profiles/eligibility_lists/$ELIGIBILITY_LIST_ID/content \
    -H 'anthropic-version: 2026-10-21' \
    -H 'anthropic-beta: platform-efs-attestation-2026-11-05' \
    -H "Authorization: Bearer $ANTHROPIC_API_KEY"
```